Advance, read, then check for failure: that is the order of operations when the Go SDK pages automatically through an Anthropic organization's members over the Claude Admin API. Given a pager called `users`, obtained from `client.Beta.Organization.Users.ListAutoPaging(ctx, params)`, advancing is `users.Next()` and reading the item at hand is `users.Current()`. The failure check follows the loop and is done with `users.Err()`.

```go
for users.Next() {
	user := users.Current() // ...
}
if err := users.Err(); err != nil { /* handle */ }
```